An application security engineer noticed that an automated review gave a puzzling result on one pull request last week, and he wants to run the same analysis on that PR again and study the outcome. The SAST Evaluation Tool in the GitHub repository anthropics/claude-code-security-review is made for this. SAST means Static Application Security Testing, and the tool runs the Claude Code Security Reviewer on any GitHub PR so that its security findings can be analyzed. Its README names three uses: testing the tool on specific PRs, evaluating performance and accuracy, and debugging security analysis issues. His case is the third. A colleague who wants to judge how accurate the reviewer is would use the same tool for the second purpose, choosing whichever pull requests she cares about.